A tech lead on a mobile banking app sees his developers running Claude Code every day, but he cannot tell how much of what it proposes they keep. He wants to know whether its output suits the way his team works.

Claude Code's built-in productivity tracking, Activity Metrics, offers two insights for this. "Lines of code accepted" tracks the actual code volume that developers are accepting and using from Claude Code. "Suggestion accept rate" shows how well Claude Code's suggestions align with a team's needs. The first tells the tech lead how much code his developers take on, and the second speaks to fit. Anthropic's guide "Scaling agentic coding across your organization," which describes both insights, also cautions that lines of code is a notoriously spotty metric when used simply by itself.